**Claude Code's colors look off in my terminal. Did any release address compatibility with different terminals?**

One early release did. Claude Code 0.2.30, dated April 2, 2025, added an ANSI color theme, and its stated purpose was better terminal compatibility. A color theme is the set of colors that Claude Code uses for its display, and ANSI refers to the standard terminal colors, so the ANSI theme is the one to look for when colors are the problem.

Version 0.2.30 contained one other change, which applied only to Macs: API keys began being stored in the macOS Keychain. You can check your installed Claude Code version with `claude --version`.